A retired teacher offering tutoring wants a website soon and has no patience for tutorials. Hostinger Horizons, Hostinger's AI builder powered by Claude, follows what its Head of Product, Dainius Kavoliunas, calls a "no code, no wait" promise. According to Anthropic's case study, the process goes like this. The user describes the idea in their own words. Within minutes, they receive a unique, fully functional website with professional copy, optimized layouts and thoughtful design. They can then iterate with the Horizons agent, asking it for changes, and once satisfied they publish with a single click. Kavoliunas put the shift this way: "Before, we offered tools that made a complex process easier. Now, we offer a product that entirely removes complexity."